The system prompt and the last `tool_result` are the two places where a developer can arrange for Claude to see the screen after every batch action, a group of `computer_toolset_20260801` calls returned in one response. In the prompt, an instruction can tell Claude to end every batch with a screenshot. On the last result of the batch, the application can add its own screenshot as an extra `image` block, without waiting for Claude to request one.